**Keeping your concurrency limit when you switch SDK helpers**

Moving from `EnvironmentWorker`, which handles polling, setup and tool runs end to end, to the session tool runner does not cost you control over simultaneous tool calls. In self-hosted Claude Managed Agents (beta), `client.beta.sessions.events.tool_runner()` runs tools for one claimed session and understands the very limit that the worker does. Values above the default of 1 require concurrency-safe tools, and `None` (TypeScript: `null`; Go: `-1`) removes the limit. The shared option is `max_concurrent_calls` (TypeScript: `maxConcurrentCalls`; Go: `MaxConcurrentCalls`).